The `cold-start-interview` skill of Anthropic's product-legal plugin (claude-for-legal repository) tells Claude to extract four things from its seed documents, the user's past launch reviews:

1. **Categories used**: what counsel actually checks, whether by formal framework or freestyle.
2. **Risk calibration**: what was raised, blocked or waved through for each launch, built into a table.
3. **Output format**: memo, ticket comment or checklist, with length, tone and structure.
4. **Common patterns**: the same issue across multiple launches, which is a systemic thing to note.